`accounting_email_listener.py` is the Python file that starts the Accounting Email Listener, a Gmail labeling script in the email-agent demo of anthropics/claude-agent-sdk-demos. Activate the virtual environment first, then run the file:

```bash
source venv/bin/activate
python accounting_email_listener.py
```

On the first run, a browser opens for Gmail authentication and the user grants the necessary permissions. The resulting token is saved as `token.pickle` for future use. Because `token.pickle` contains sensitive data, it must never be committed to version control.